# Troubleshooting: credentials and `type` values for MCP servers in the Python Agent SDK

These entries cover Model Context Protocol (MCP) server configuration passed to `ClaudeAgentOptions` in the Python Claude Agent SDK.

## My locally launched server cannot reach its external service

Check whether the server received its credentials, since most MCP servers need authentication for outside services. A server started with `"command"` and `"args"` gets API keys and tokens from an `"env"` dictionary in the same entry:

```python
"api-server": {
    "command": "npx",
    "args": ["-y", "<MCP_SERVER_PACKAGE>"],
    "env": {"API_KEY": os.environ["API_KEY"]},
}
```

Replace `<MCP_SERVER_PACKAGE>` with the real package. TypeScript writes the field as `env: { API_KEY: process.env.API_KEY }`.

## I don't know where the token goes for a server reached by URL

For HTTP and SSE servers, authentication belongs in `"headers"`:

```python
options = ClaudeAgentOptions(
    mcp_servers={
        "secure-api": {
            "type": "http",
            "url": "https://api.example.com/mcp",
            "headers": {"Authorization": f"Bearer {os.environ['API_TOKEN']}"},
        }
    },
    allowed_tools=["mcp__secure-api__*"],
)
```

## The server uses SSE and my entry says `"http"`

Set the type to `"sse"` and use the server's SSE URL. The header stays the same, and TypeScript uses identical `type`, `url` and `headers` fields under `mcpServers`.

```python
options = ClaudeAgentOptions(
    mcp_servers={
        "remote-api": {
            "type": "sse",
            "url": "https://api.example.com/mcp/sse",
            "headers": {"Authorization": f"Bearer {os.environ['API_TOKEN']}"},
        }
    },
    allowed_tools=["mcp__remote-api__*"],
)
```

## I copied `"type": "streamable-http"` from a config file into my code

Change it to `"http"`. The longer spelling is an alias that `.mcp.json` and other JSON config files accept. The only value declared by the SDKs' `McpHttpServerConfig` type is `"http"`, so servers passed in code should use it for the streamable HTTP transport.